Keeping old systems running absorbs most government IT spending, Anthropic says on its Claude for government page. The company argues that this money can move from maintenance toward new outcomes once stalled modernization projects resume. The tool it proposes for restarting them is Claude, which Anthropic describes as reading an agency's legacy code, producing documentation for it, and rewriting it in a modern language.